**"Check your network or VPN and try again, or quit and reopen Claude"**

This card appears in a Claude Desktop SSH remote session when the host needs the device's OpenSSH client but the built-in SSH client made the connection. The app used the built-in client because the configuration from the Enterprise Admin Console or a bootstrap server hasn't loaded. The title gives the steps: check the network or VPN and retry, or quit and reopen the app.